When a researcher and their principal investigator (PI) judge a project by different frameworks and have never talked about it, that counts as a warning sign. So does measuring a tool with basic science metrics, or the reverse. Both are named in the warning list of Optimization Function Selection, a skill that helps scientists pick how their work should be evaluated, included in the bio-research plugin of Anthropic's knowledge-work-plugins GitHub repository.